**Timeout, retry, refusal: deciding the next move**

Whether the customer ended up linked determines what follows this sequence in Linked billing (Claude Platform OAuth, beta), so look that up first, for example in your app's **Linked customers** list in the Claude Console. A linked customer means that the response you never received carried the connection ID and OAuth tokens, which now need recovering. An unlinked customer means starting over with a new pushed authorization request. The refusal that triggers this check is `invalid_grant` on the retried code exchange.